For the type `IZoomVideoSDK` to be usable in a Zoom Video SDK for Windows project, a file needs `#include "zoom_video_sdk_interface.h"` together with the SDK namespace. The namespace can be brought in either with `using namespace ZOOMVIDEOSDK_NAMESPACE;` or with `USING_ZOOM_VIDEO_SDK_NAMESPACE`. An absent include or namespace is what the Build Errors Guide of the Zoom plugin blames for this error:

```
error C2027: use of undefined type 'ZOOMVIDEOSDK_NAMESPACE::IZoomVideoSDK'
```